`config.cloud.packages` is the package manager configuration of `anthropic_beta_environment` in the Anthropic Terraform provider. It takes optional lists of packages to install: `apt` (Ubuntu/Debian), `cargo` (Rust), `gem` (Ruby), `go` (Go), `npm` (Node.js) and `pip` (Python). An optional `type` string has the single available value "packages". Under `limited` networking, the attribute requires `networking.allow_package_managers` to be `true`. Omitting `packages` on update preserves the existing value.

```terraform
packages = { pip = ["pandas", "numpy"] }
```